Five headings structure the competitive analysis in the research-agent demo of anthropics/claude-agent-sdk-demos, Anthropic's GitHub repository. The work starts with a Company/Product Overview and continues with a Product/Service Analysis. Market Position comes third, Recent Developments fourth, and Strategic Direction closes the list. Together these make up the "Analysis Framework" in the prompt for the demo's `/competitive-analysis` slash command, which takes a company or product name as its argument.